`attribution` is the Claude Code setting that customizes the attribution added to commits and pull requests. `attribution.commit` changes or hides the trailer Claude Code adds to commits. `attribution.pr` changes or hides the attribution line in pull request descriptions. `attribution.sessionUrl` omits the claude.ai session link from cloud and Remote Control commits. All of these keys can go in any settings file: user, project, local or managed.